Counting only the bugs a model catches can reward it for raising every possible concern, and counting only false alarms can flatter a model that says little and misses important defects. That argument, from Deloitte Consulting LLP CIO Carl Bennett, is why catches, misses and false alarms are measured together in code review tests built around known defects at Deloitte. On those tests, Deloitte reported that Claude Opus 5.5 found more of the known bugs and left reviewers with less noise.